**`BetaClaudeCodeManagedSettingsConfiguration`**

`BetaClaudeCodeManagedSettingsConfiguration` is the object returned by the Claude API endpoint `GET /v1/organizations/claude_code/managed_settings/configuration`, part of the beta Claude Code Managed Settings API for Claude Enterprise organizations only. It has five fields: `type`, which is always `claude_code_managed_settings_configuration`, plus `mode`, `mode_updated_at`, `rbac_group_order` and `rbac_group_order_version`. An example `200` response:

```json
{
  "mode": {
    "type": "organization"
  },
  "mode_updated_at": "2019-12-27T18:11:19.117Z",
  "rbac_group_order": [
    "rbac_group_012rppKaSVsmTo6NqRDXQXNF"
  ],
  "rbac_group_order_version": "rbac_group_order_version",
  "type": "claude_code_managed_settings_configuration"
}
```